`browser_toolset_20260801`, the browser use tool, is available on Microsoft Foundry (hosted on Azure) in Messages API requests. It lets Claude handle webpages both through their structure and through screenshots, inside a browser your application runs. Seven models support it on this platform: Claude Opus 5.5, Claude Opus 5, Claude Opus 4.8, Claude Sonnet 5.6, Claude Sonnet 5.5, Claude Sonnet 5, and Claude Haiku 5.5. Microsoft Foundry (hosted on Anthropic) has its own, longer model list.